**Q: I assumed slash command autocomplete in Claude Code only works at the very beginning of a line. Half the time I want to mention a command mid-sentence. Am I out of luck?**

No, completion works partway through a prompt as well. After a space, type `/` and the first letters of the command's name:

```
run the tests, then /com
```

If you can't recall how the name begins, type a bare `/` after a space and press `Tab`. That lists every command, in fullscreen rendering and outside it.

One limit matters here. Completing a command in the middle of a sentence does not make Claude Code execute it. Claude Code runs a command itself only when that command starts your message.